Someone building an interactive UI over the Model Context Protocol (MCP), or adding support for such UIs to a host, can start from maintained code. The MCP Apps Working Group provides example servers, host integration examples, and a reference host, and it looks after the SDK that goes with them. That SDK for the MCP Apps extension carries the package name `@modelcontextprotocol/ext-apps`.